Six or more entries in a Claude Platform report's grouping list don't necessarily break the five-dimension cap, since the Usage and Cost Analytics API leaves project tags out of that count. Grouping by project is different: `claude_project_id` is one of the five that `group_by` allows. Tags still have their own grouping limits. When a dimension such as `model` sits beside a project or project tag grouping, the request must state where its range ends, through `ending_at`. These rules belong to the beta `analytics-usage-cost-2026-08-24`.